# Choosing a platform guide for the Zoom Meeting SDK

The Zoom Meeting SDK embeds the Zoom meeting experience in another application. The `build-zoom-meeting-sdk-app` skill, part of the partner-built Zoom plugin in anthropics/knowledge-work-plugins, routes to separate guides for nine platforms: Android, iOS, macOS, Unreal Engine, Linux, React Native, Electron, Windows and Web. This guide follows the skill's own descriptions.

**First, check the product.** The Meeting SDK starts from Zoom's own UI and lets you customize on top of it. With the Zoom Video SDK, by contrast, the developer builds the UI from scratch. If starting from Zoom's interface suits the project, pick a platform below.

**If you are building a headless bot,** use the Linux guides. The skill describes the Linux SDK as serving C++ headless bots with raw media access.

**If you are building a C++ desktop application with raw media access,** use the Windows guide, which covers that case.

**If your desktop app is built on Electron,** use the Electron guide. That SDK is a desktop wrapper, and its guide covers module controllers and raw data.

**If your mobile app uses React Native,** use the React Native guide, which treats that SDK as an iOS/Android wrapper. Android and iOS also have guides of their own.

**If you work in Unreal Engine,** use the Unreal guide for the C++/Blueprint wrapper, and read its reference map, which includes version-lag notes.

**If you target macOS,** a dedicated macOS guide exists.

**If the meeting runs in a browser,** use the Web reference, which covers both Component View (the meeting embedded in a div) and Client View (the full-page Zoom UI).